Reviewing a teammate's Helm changes for an amateur football league's fixtures tool, a developer notices that the two clusters reuse one credential and split another. It looks inconsistent. The clusters serve a single Claude Enterprise MCP tunnel, so should they not match in everything?

The guidance depends on the kind of credential.

- **Connect tokens stay separate.** Each install of the tunnel stack gets its own, so revoking one leaves the other installs connected.
- **Your own certificate authority (CA) is shared.** A tunnel holds two CAs at most, and each install with a setup token adds one. A CA common to both clusters preserves room for a replacement.

The teammate's change is right if the `tunnel-connect` Secret holds a different token in each cluster while `tunnel-ca` holds the same CA. Those Secret names change when a connect token or your own CA is replaced.